# Decision guide: choosing a review trigger in Code Review for Claude Code

A review trigger decides when Code Review for Claude Code examines a GitHub pull request (PR). The feature is available on Team and Enterprise plans without zero data retention, and each repository gets its own trigger. The choice affects spending, because reviews are billed separately through usage credits, outside the plan's included usage, and each review's cost scales with PR size and complexity.

| Trigger | When a review runs | Choose it when |
| --- | --- | --- |
| Once after PR creation | One time, when a PR is opened or marked ready for review | You want one automatic review per PR |
| After every push | On each push to the PR branch | You want new issues caught as the PR evolves |
| Manual | Only when someone comments "@claude review" | The repository is high-traffic and you want to select which PRs get reviewed |

"After every push" has an added benefit: when you fix an issue that was flagged earlier, Claude auto-resolves the thread. It also runs the most reviews and is the most expensive option.

The repository setting can be supplemented on individual PRs through comments. Whatever trigger is configured, "@claude review" starts a single review and does not opt the PR into push-triggered reviews. "@claude review always" starts a review and opts that PR into reviews on later pushes, and "@claude review stop" turns those off.

To compare spending across repositories, look at the repositories table in the **Code Review** section, which lists each repository's average cost per review based on recent activity. Reviews take 20 minutes on average to complete.